Before linking an app to Claude, a person may want to know what the connector is used for, whether it can write data as well as read it, and where it is available. Those details appear on the connector's page in the Connectors Directory, which opens on Claude, on Claude Desktop and in Claude for iOS and Android. Beyond the listed entries, Claude accepts custom connectors, and any service with support for MCP, an open standard, can be connected too.